**Comparison: What Three Zoom Video SDK Android Apps Put on Screen**

The Zoom plugin, a partner-built Claude plugin in Anthropic's knowledge-work-plugins GitHub repository, includes an Android guide to the Zoom Video SDK. Three of the app scenarios in that guide say specific things about the user interface (UI), and each stresses a different element.

| Scenario | Controls or state shown | Other listed behavior |
|---|---|---|
| Telehealth mobile room | Role-specific controls for mute, video and share | Patient and provider join by appointment topic |
| Creator live session app | Host and co-host moderation controls with a hand-raise queue | Event-driven participant tile updates |
| Education small-group Android client | Local recording policy and consent state | Dynamic layouts for active speaker and breakout-like flows |

Roles matter in two of the three. The telehealth app has a patient and a provider, who enter through the appointment topic, and it draws mute, video and share controls according to role. The creator app names the host and co-host as the roles that hold moderation controls, and it pairs those controls with a queue of raised hands.

A changing display also appears in two of the three. Participant tiles in the creator app are updated in an event-driven way, meaning that they change in response to events. The education client relies on dynamic layouts, which serve the active speaker and flows that the guide calls "breakout-like".

Recording is mentioned only for the education client among these three. That app surfaces both the local recording policy and the consent state in its UI.